Someone shopping online for a new job's first week can find a jacket easily enough. Working out which shirt and trousers go with it is harder when the site shows items one at a time.

J.Crew's Style Advisor is built around that gap. It uses Claude to offer a more personalized way to shop online, with complete looks instead of individual products. The unit it offers is the whole look, so a shopper sees pieces together and does not have to start from a single item. The Claude Resources page describes Style Advisor as new and covers it under Retail & consumer goods, in a story titled "J.Crew brings its signature approach to styling to life with Claude."